**Q: I definitely set `ANTHROPIC_API_KEY`, so why does Claude Code still say "Not authenticated"?**

Three causes are common. First, you may have exported the key in a different shell from the one running Claude Code. Check in the shell you are using:

```bash
echo $ANTHROPIC_API_KEY
```

Second, Claude Code may not yet have been told to trust the key. It prompts once on first use, and the key needs your approval.

Third, the key may be a Console key while your organization requires SSO (single sign-on) login instead. In that case the key is the wrong sign-in method for your organization, even when the variable is set correctly.